Raj practices alone. Some days he tracks the history of a client's dispute, and other days he works through an opponent's production, so he is unsure which kind of timeline he will get by default.

The chronology skill in the litigation-legal plugin (Anthropic's anthropics/claude-for-legal repository) has two modes. `--matter` follows the matter's history, and `--documents` follows a document production. The skill picks the default from the user's `## Role` in the plugin's CLAUDE.md, and the user can override it for a single run with a flag. When the role is `solo` or `other`, the default is `--matter`, but the skill mentions both modes on the first run and lets the user pick.

Either way, Raj gets the same output structure: a timeline, 🔴/🟡/⚪ significance tags, gaps and a statement-of-facts (SoF) variant. The modes differ in source profile and significance frame.